**When a skill applies in Claude Desktop for Claude for Government**

A skill in Claude Desktop connected to Claude for Government takes effect in two situations only: a task matches it, or the user selects it. It does not apply to every conversation. That limit matters for a team replacing a shared project from Claude for Government Web. If the project's instructions are needed in every conversation, each person can keep their own copy of the project instead of relying on the skill.